**roadmap-update: Update status**

"Update status" is the operation in the roadmap-update skill of Anthropic's Product Management plugin that changes the status of existing roadmap items. It offers six options: not started, in progress, at risk, blocked, completed and cut. Two of them carry an extra instruction. For an item marked "at risk" or "blocked", the skill tells Claude to ask for the blocker and the mitigation plan.